After a Terraform teardown of a Claude Managed Agents setup, the environment is deleted while the agent is archived. That difference follows the resource type in the beta Anthropic Terraform provider: archiving is the outcome for `anthropic_beta_agent`, and deletion is the outcome for `anthropic_beta_environment`. Both results come from one `terraform destroy` run, once deletion protection has been turned off for the two resources.